Before letting a tool write commit messages for her open-source library, a maintainer named Ingrid wants to know what it looks at. Her project has a recognizable way of phrasing commits, and she has some edits marked for the next commit and others not yet marked.

The Commit Commands plugin, listed in the Claude marketplace, draws on two things. It automatically analyzes both staged changes, those already marked for the next commit, and unstaged changes, those not yet marked. It also bases the message it generates on the repository's recent commit history. The first source tells it what was edited, and the second is how it picks up the phrasing that Ingrid's contributors have been using, in line with the listing's statement that messages match existing style conventions.